**If an Owner revokes a connect token on our Claude Enterprise MCP tunnel, does the whole tunnel go down? I've always understood revocation to be all-or-nothing.**

It depends on how the tokens were handed out. When every install of the tunnel stack, meaning each cluster or host that serves the tunnel, has a connect token of its own, revoking one leaves the other installs connected. That is the reason one token per install is the best practice.

The difference shows when you remove an install. With separate tokens, you ask an Owner to find the departing install's connect token by name on the tunnel's page and revoke it. If another install shares that token, you have to keep it through the removal steps and replace it on the remaining install afterward.